**Q: We may run Claude through Microsoft Foundry for one team and Google Cloud for another. Are structured outputs available on both, and at what maturity?**

Both are covered, and the status is stable. Structured outputs, which make Claude's response follow a JSON schema sent with the request, are a stable feature overall, and each supported platform carries stable status as well:

- Claude API
- Amazon Bedrock
- Amazon Bedrock (bedrock-runtime)
- Claude Platform on AWS
- Claude Models on Google Cloud (Anthropic managed)
- Claude Models on Google Cloud (Google managed)
- Microsoft Foundry

On Google Cloud, the Anthropic managed and Google managed offerings are both stable, so your second team has the feature with either one. You still need a model that supports structured outputs, such as `claude-opus-5-6` or `claude-sonnet-5-6`.